`baseModelIdentifier` tells an Amazon Bedrock finetuning job which base model to start from. In the Claude Cookbook finetuning tutorial published August 19, 2024, its value is a foundation-model ARN passed to the `boto3` method `create_model_customization_job`. The title and the code do not match: the title names Claude 3 Haiku, while the Python code sets this ARN:

```python
base_model_id = (
    "arn:aws:bedrock:us-east-1::foundation-model/anthropic.claude-haiku-4-5-20251001-v1:0:200k"
)
```

The variable is then supplied as `baseModelIdentifier=base_model_id`.